**Q: I'm fairly new to this and want to get the error handling right before we adopt Claude Opus 5.6. I've heard there's a new stop reason for Structured Outputs v2. What does my app have to catch?**

Two signals, according to Anthropic's Dec 21, 2026 changelog entry on Structured Outputs v2. Claude Opus 5.6 and Claude Sonnet 5.6 no longer come with a guarantee that a response matches your schema. The first signal is the stop reason `schema_enforcement_failed`, which ends a response that can't match. The second is a 400 error, which Amazon Bedrock returned in place of that stop reason at the time of the entry. Anthropic said apps need to handle both, so a check for the stop reason alone would miss the Bedrock failure.